When a user of the Litigation Legal plugin for Claude says something like "draft the [section]", the goal is a part of a brief written in house style that agrees with the case theory. Each fact is to carry a citation, each case is to be checked, and each argument is to connect back to that theory. The included item that does this drafting is named brief-section-drafter.